A grants officer preparing a briefing on AI in nonprofits needs results that cover more than one department. Prosper Global, a global humanitarian organization, surveyed its Claude pilot partway through, in what it calls a midline survey. The pilot spanned 13 teams, and the survey covered 42 users. It found an average time reduction of 88% across tracked tasks. Prosper Global also reported more than 540 hours saved in a single month across 29 tracked tasks. Each number has a defined scope that belongs in the briefing: the 88% is an average over the tasks that were tracked, not over all of the organization's work, and the hours saved refer to one month and those 29 tasks during the pilot.